A multi-turn Java agent that streams from Claude opens a new response on every turn, and each needs closing once its events have been read. The responses have type `StreamResponse<BetaRawMessageStreamEvent>` and come from `runner.streaming()` on the Java SDK's beta tool runner. You do not need an explicit close call for each, because naming the loop variable in a try-with-resources statement takes care of it.

```java
// runner is a BetaToolRunner
for (StreamResponse<BetaRawMessageStreamEvent> stream : runner.streaming()) {
    try (stream) { // closed when this block ends
        stream.stream().forEach(event -> IO.println("event: " + event));
    }
}
```